**Q: How does the eval-audit-and-sweep skill want Claude to launch the sweep, and how much should run at once?**

Claude is told to start it from the main session as a background process. Handing it to a subagent that then exits tends to get the process tree reaped mid-run. The skill, from the "Picking the Right Model" workshop, runs every cell (model-and-settings combination) of every trial concurrently, since the API will rate-limit if needed and most harnesses already retry on 429s. One caveat applies: cells run under different concurrency loads have wall-clock latency that is not comparable, because retry backoff inflates duration. Tokens and cost are unaffected, but the TTLT (time to last token) plot is only indicative unless every cell ran under the same load.